**How do I swap or remove the advisor when my history has thinking blocks?**

*Long-running agent on the Claude Messages API, lots of thinking blocks so far. I'd like to change the advisor model without starting over. Is there a setting I can flip for one request?*

There is a setting, but one request isn't enough. Set `thinking.block_binding.prefix_mismatch_behavior` to `"drop_block"` on the request that makes the change and on each later request in that conversation. The API then discards the affected thinking blocks.

It's needed because removing or editing the advisor tool (the beta feature through which an executor model consults an advisor model) is an edit to `tools`. Such an edit invalidates earlier thinking blocks and can trigger a 400 if the executor runs the prefix check. The setting is itself in beta and requires the `thinking-binding-controls-2026-08-01` header.